Claude Code's Bash sandboxing covers more than the tool in its name. Claude acts through tools, and the three that run shell commands are all covered. Bash runs shell commands such as builds and tests. PowerShell runs PowerShell commands, provided you turn on the PowerShell tool. Monitor runs a command in the background and streams its output to Claude. Any program started by a Bash, PowerShell, or Monitor command runs in the sandbox as well, and subagents use that same sandbox.